Your sandbox worker, the process you operate for a self-hosted sandbox in Claude Managed Agents (beta), is able to execute custom tools itself. A custom tool is one implemented in your code. Since the worker runs inside your sandbox, each tool it executes can use the internal services, credentials and network egress that you configured for that sandbox. Anything outside that configuration is out of the tool's reach. This placement fits tools that depend on internal systems, such as a fulfillment system.